Look at the `iss` claim in a JWT from your OIDC provider: it might read `https://oidc.eks.us-west-2.amazonaws.com/id/EXAMPLE` or `https://token.actions.githubusercontent.com`. To let JWTs from that provider assert workload identity for your Anthropic organization, you enter that value exactly as the issuer URL, alongside a JWKS source for the signature-verification keys. The Workload Identity Federation resource that holds this pair of settings is the federation issuer, whose ID begins with `fdis_`.